Before signing off a colleague's costing, a senior estimator wants to know whether the labor figure behind it was an agreed number or an assumption.

The Claude for Manufacturing plugin answers on the internal artifact itself. It puts a rate's source next to the value, so that an estimator can see which route priced the job. For the labor rate, the source is one of three:

- `MFG_LABOR_RATE`, when the environment variable supplied the rate.
- *plant profile (confirmed)*, when a named person gave the rate and approved it.
- *plant profile (placeholder)*, when the rate is assumed and not confirmed.

If she reads *plant profile (placeholder)* beside the labor value, the job was priced on an unconfirmed figure, one that also carries the label "placeholder rate — not confirmed".